Looking up a key on a `serde_json::Value` yields `null` rather than panicking, and reviewers of the Anthropic SDK for Rust leave such reads unreported. They also pass over a call to `clone` on a resource handle or a `Client`, and a `_` match arm that skips block or event kinds the code does not need. These three exemptions appear under "Don't report these" in the rules for hand-written code in REVIEW.md, part of the anthropic-sdk-rust repository.